A controller asks exactly where the plant's labor rate and margin will be kept, which outputs will show them, and whether standard cost is treated the same way.

The Claude for Manufacturing plugin's `onboarding` skill answers in three parts. Storage: commercial rates live in an `MFG_*` environment variable or the rates file, never in a file that could be committed or copied between customers. Audience: they appear on internal artifacts, namely the cost-basis sheet, the internal margin line and priced downtime. They never appear on a customer-facing artifact, the setup summary, the config profile page, the gaps list, sample data or logs. Exemption: standard cost and scrap costing basis are not subject to these rules, because they sit in the ERP, where plenty of internal people see them.